**`GET /` on the copilot-kit-ag-ui server**

`GET /` on the server of the copilot-kit-ag-ui demo (a Claude Managed Agents finance assistant in Anthropic's claude-quickstarts repository) returns the built web page, `web/dist/index.html`. The server has no SPA catch-all, meaning no fallback route that serves the single-page app for any path, so unknown paths return 404. The demo's `verify` skill uses this request as a probe against a server started with `PORT=8799`:

```
GET :8799/
```